# Same requirement, different signals: Claude Opus 5.6 retention by platform

Claude Opus 5.6 is classed as a Covered Model, a status that the models its migration paths start from (earlier Opus models and Claude Sonnet 5 or later) do not have. It requires 30-day data retention, and the exception is an organization eligible to use it with zero data retention (ZDR). The requirement follows the model onto cloud platforms, where retention might need to be turned on, but it surfaces differently from place to place.

| Platform | What to expect |
| --- | --- |
| Claude API | A request that doesn't meet the requirement fails with a 400 error. |
| Claude Models on Google Cloud (Google managed) | Requests fail with a 403 error until data sharing is turned on. Projects approved for ZDR use of the model are exempt. |
| Amazon Bedrock | Retention that the account enabled earlier for another model can extend to Claude Opus 5.6. |

Two practical points follow. Monitoring that watches only for 400 responses will miss the Google-managed case, where the status is 403 and the remedy is the data sharing setting rather than an edit to the request.

On Amazon Bedrock, an existing account setting can determine how Claude Opus 5.6 traffic is treated even though nobody changed it for this model. Reading the Amazon Bedrock data retention rules belongs before the switch, and those rules also say who can use the model in AWS GovCloud (US).